If you sign in to Claude Code with an Anthropic Console account and requests come back as `API Error: 403 Request not allowed`, check which role your account was given. Role assignment is done by an admin from the Members page of the Console (platform.claude.com/settings/members), so ask one to look there. The role your account needs is either "Developer" or "Claude Code".